`"https://api.anthropic.com"` is the address that a freshly built `AnthropicClient` in the Anthropic C# SDK targets unless told otherwise. The two credential options, `ApiKey` and `AuthToken`, get no such fallback; their default is none. To send Claude API traffic to another address, set the environment variable `ANTHROPIC_BASE_URL` or assign the property that holds this default, which is `BaseUrl`.